One company an analyst covers published a forecast for next quarter, while another declined to offer any. He needs a consistent way to treat both. Step 8 of the earnings-analysis skill's workflow, in the earnings-reviewer plugin of Anthropic's financial-services repository, handles guidance analysis with two branches, guidance being the company's own forecast.

When a company provided guidance, Claude is told to compare the new guidance with prior guidance, and with internal estimates and Street (consensus analyst) estimates. It also assesses credibility by asking whether the company has a track record of sandbagging, meaning setting the bar low, or of beating. It then identifies the key assumptions behind the guidance.

When a company did not provide guidance, the skill says to note this explicitly and to provide an independent outlook based on the results and commentary. The second company therefore still receives a forward view.